Sentence stems and a vocabulary glossary belong on every student worksheet, including those for at-level and above-level students, and are not reserved for the Below group. That UDL default sits alongside two others that take effect without comment when a teacher leaves them unstated: three tiers (below / at / above) and coverage of the whole lesson, from all its phases through the exit ticket. Claude takes these settings from rule R8, "Scope and defaults," in the social studies reference of Anthropic's `k12-lesson-differentiation` skill.